**I negotiate contracts for a living, so I'm curious: how does Curative's agent handle a practice's markup, and what happens once the deal is signed?**

Gwen, the provider-contracting agent at the health insurer Curative, takes the practice's redlines (its marked-up changes to the contract) and checks them against Curative's policy document. It then writes Python to merge both sides' changes into a final document. Anthropic's November 10, 2026 article says the path from form to signature can be as quick as an hour.

After signing, other agents take over. A separate credentialing agent checks the provider's licenses, and agents load the provider's data and contract so that claims can price against it.